Someone with no account and no credentials reaches a working Claude API response in three moves. Registering at https://platform.claude.com/ provides the Claude Console account. Next comes a way to prove identity, which is either an API key or a sign-in made with the `ant` command-line tool. The request itself can then go out in whichever form suits the developer: a cURL command, an `ant` command, or a few lines of code using an Anthropic SDK. This account, authentication and request sequence is the Claude Platform quickstart.